# Design Note: Who Controls Access Through a Claude Custom Connector

A custom connector joins Claude to a remote Model Context Protocol (MCP) server, either an existing one or one you built for your own tool. Anthropic may not have verified that service, and once it is connected Claude can both access it and act in it. On Team and Enterprise plans, access is decided in two stages.

**Stage one: adding the connector.** Building and hosting a remote MCP connector is open to anyone. Adding one to an organization is not.

| Plan | Who can add a custom connector |
|---|---|
| Team | Owners and Primary Owners |
| Enterprise | Owners, Primary Owners, and people with a custom role that includes Manage access to Libraries |

**Stage two: connecting to it.** Once the connector is in the organization, each user connects to it and enables it individually. Because of this step, Claude reaches only the tools and data that the particular user can reach.

**The exception.** A connector that uses a shared credential, such as an API key, doesn't follow individual permissions. Everyone who uses that connector gets the access that the credential carries, so the scope of the key is what to examine before adding it.

**Connecting without a personal sign-in.** While adding a custom connector, some Team and Enterprise organizations see an "Auto-connect" option. It allows members to connect without signing in themselves, and it is configured after the connector has been added.